A developer runs a hotel concierge chatbot from a small shell-scripted service that talks to the Claude API with cURL. Guests chat for a long time, and every turn uploads the whole history again. The developer wants smaller requests but has no SDK helper object available in a shell script.

Message threads, a beta feature of the Messages API, keep a conversation on the server briefly so that later turns carry only new messages. The SDK thread helper is optional. The developer can add the `thread` field to each request by hand, using cURL, the CLI, or an ordinary SDK request.

The first request includes `"thread": {"type": "create"}`, and later ones include `"thread": {"type": "continue", "previous_message_id": "<previous id>"}`. Every request of the thread, not just the first, needs the beta `message-threads-2026-08-12` in the `anthropic-beta` header.